Tortious interference with contract, as the claim-chart skill in Anthropic's litigation-legal plugin templates it, rests on Restatement (Second) of Torts § 766 and CACI 2201, CACI being California's pattern jury instructions. Five baseline elements make up the template: a valid contract between the plaintiff and a third party, the defendant's knowledge of that contract, intentional acts by the defendant designed to induce breach or disruption, actual breach or disruption, and damages. Users are to confirm the elements against their jurisdiction's pattern instruction or statute before mapping.